**Restricting and configuring Code sessions in Claude Desktop on 3P**

Disabling local Code sessions in Claude Desktop on 3P (third-party) is the job of `disableDesktopLocalSessions`, while blocking WSL sessions uses a separate key, `disableWslSessions`. The iOS Simulator is allowed through `iosSimulatorEnabled`, and Claude Code's corporate launcher is chosen with `claudeCodeProcessWrapperEnabled`. Allowing Code Mode where the sandbox is required corresponds to `codeModeWithSandboxEnabled`. All five are Capabilities settings. The local-session, iOS Simulator and launcher keys also work with the Admin Console, whereas the WSL and Code Mode keys are not marked for it.